Every morning, a ski resort's Python script asks Claude for a snow report and then for a lift-status blurb. Only the blurb request ever shows up in the developer's traces. Reading the file top to bottom, she finds her OpenTelemetry setup sitting between the two requests.

The Anthropic SDK emits a span, a record of one operation, for each request it sends. It relies on the tracer provider that the application registers, which is the OpenTelemetry object that creates spans and passes them to the application's exporter. That provider has to be registered before the first call she wants traced, so the setup moves above both requests:

```python
provider = TracerProvider()
provider.add_span_processor(SimpleSpanProcessor(ConsoleSpanExporter()))
trace.set_tracer_provider(provider)

client = Anthropic()
# snow report request and lift-status request follow
```

The two `client.messages.create` calls need no edits.